**How do I remove an RBAC group from my organization through the Claude API?**

Send a `DELETE` request to `/v1/organizations/rbac_groups/{rbac_group_id}`, replacing the placeholder with the ID of the group you want gone. This is the Delete RBAC Group endpoint, which sits in the beta part of the Claude API reference. RBAC stands for role-based access control.

Two conditions apply. First, the RBAC Groups API is available to Claude Enterprise organizations only. Second, a group that an identity provider provisioned (its source type is `"scim"`) cannot be deleted via the API while a directory is connected. If your organization is on Claude Enterprise and the group isn't blocked by that rule, this endpoint is the one to call.